**How does Claude format a review when I run /metrics-review?**

The metrics-review skill in Anthropic's product-management plugin, invoked as `/metrics-review $ARGUMENTS`, gives Claude three output instructions. It is told to use tables for the scorecard, to use clear status indicators, and to keep the summary tight enough that the reader gets the essential story in 30 seconds. The skill's scorecard template looks like this:

```
| Metric | Current | Previous | Change | Target | Status |
|---|---|---|---|---|---|
| [Metric] | [Value] | [Value] | [+/- %] | [Target] | [On track / At risk / Miss] |
```